A weekly business brief from Claude grows with the number of tools behind it. An owner with only accounting software connected sees one section, and connecting a CRM afterward brings a second. Checking a figure is straightforward, because the brief records the tools that were read and each number can be confirmed where it came from. This section-per-tool layout belongs to /monday-brief, a skill in the Claude for Small Business plugin.